# Threat model: where Claude-written code meets your systems

Programmatic tool calling has Claude write code that calls your tools. Whoever executes that code carries the exposure, so this model reviews the three implementations in turn.

**Client-side direct execution.** You give Claude a code execution tool and describe the functions available in that environment. When Claude calls the tool with code, your application runs it locally, where those functions are defined.
- Exposure: the code is untrusted and runs outside any sandbox. Tool calls can be vectors for code injection.
- What you gain: minimal re-architecting of the application, plus full control over the environment and instructions.

**Self-managed sandboxed execution.** Claude sees the same arrangement, but the code runs in a sandboxed container with security restrictions, for example no network egress.
- Exposure: execution is safe on your own infrastructure. A tool that needs an external resource, however, requires a protocol for running its calls outside the sandbox.
- What it costs: you manage both the infrastructure and the inter-process communication, and the system is complex to build and maintain. Full control over the execution environment stays with you here too.

**Anthropic-managed execution.** This is sandboxed execution in managed form, available on supported platforms and models, such as Claude Opus 5.6 on the Claude API, with code execution tool version `code_execution_20260120` or later.
- Who operates it: Anthropic handles container management, code execution and secure tool call communication, in an opinionated Python environment tuned for Claude.
- Data: the feature shares its sandbox containers with code execution. Container data, including execution artifacts and outputs, is retained for up to 30 days, and the feature is not eligible for zero data retention.